A ski resort's guest app handles two streams of chat: one-line questions about lift hours, and long back-and-forth sessions to plan a group lesson package. The developer wants the simple stream to feel quicker and wonders whether every chat must run on the same Claude model.

It need not. On Claude Platform, different kinds of traffic can run on different models, so the lift-hours chats can go to one model and the planning chats to another. The rule is about timing: choose the model per conversation, at its start, and keep it until the conversation ends. Switching models partway through starts the prompt cache over, and for many pairs of models it drops the earlier model's thinking. When a single planning chat swings between easy and hard turns, the setting to change is effort, which governs how many tokens the model spends.